A take-over is a way to deny a tool call from inside the loop of the tool runner (beta) in Anthropic's Claude API SDKs. The runner yields each assistant message before the tools run. Your code inspects the tool call in that message, then sends the assistant message and a `tool_result` for every call itself. Support differs by language. In TypeScript, Java, PHP and Ruby, a take-over can stop the tool function. In Python and C#, the function still runs afterward, and Go offers no take-over at all, so those three SDKs need the gate inside the function. Limit the number of turns when you take over.